**Anthropic gave us a later date for one model. Does that postpone all of our end-customer ZDR eligibility work?**

Only for that model. The general rule is that a platform completes the eligibility steps before offering zero data retention (ZDR) to an end customer, meaning one of its own customers, on the models that the check covers. When Anthropic gives you a later date for a specific model, the steps for that model are due by that date instead. Other covered models stay on the general rule, so finish the steps before you offer ZDR on them.

Watch the terms as well. You might need to accept the Platform Zero Data Retention terms before that later date arrives.